Finding the people, teams and processes relevant to a question, and seeing how they relate to one another, is possible in Claude once Ontora is connected. The supporting material, meaning quotes, transcripts and reports, can be reviewed there too. Ontora's listing in the Claude marketplace states that questions asked of Claude about the organization get answers "grounded in your team's knowledge and source evidence."